**Four source identities starting with `anthropic-efs-maint-`. Four roles, or one? And what can they touch?**

All four belong to a single role, the maintenance role in the Enterprise Frontier Safeguards (EFS) CloudFormation template for a customer-held S3 bucket. It accepts `anthropic-efs-maint-manifest`, `anthropic-efs-maint-rewrite`, `anthropic-efs-maint-reclaim` and `anthropic-efs-maint-backstop`.

Under `slab/`, `media/` and `slab-manifest/`, and under the same folders inside `safeguards-data/`, its statement `ReadWriteSoftDeleteRetentionPrefixes` allows these actions:

```yaml
Action: ["s3:GetObject", "s3:GetObjectVersion", "s3:PutObject", "s3:DeleteObject", "s3:AbortMultipartUpload", "s3:ListMultipartUploadParts"]
```

The list includes `s3:DeleteObject` but not `s3:DeleteObjectVersion`. Its deletes in this versioned bucket are therefore soft deletes, and the role never removes an object version, whichever of the four identities it was assumed with.